The tres-rollup-rules skill in the TRES Finance plugin for Claude Code presents its proposed rollup rules as a standalone HTML file. Claude writes it to the working directory under a name such as `rollup-rules-proposal.html` and tells the user the path. The file is built verbatim from `references/proposal-html-template.html`: the CSS and skeleton are copied as they are, and only the `<!-- PLACEHOLDER -->` comments are replaced with data rows. The skill forbids regenerating the CSS or layout and targets a body under 4000 tokens.